Anthropic's Claude changelog entry "Console API keys can now only view and test telemetry destinations", dated December 16, 2026, carries two classification labels. Its department is "IT and admins", and its account type is "API". The entry describes how Console API keys were limited to viewing and testing telemetry destinations, with additions, changes and deletions moved to the Console, an admin sign-in to the ant CLI, or a service account's admin token.